`platform = "aws"` configures the Anthropic Terraform provider for Claude Platform on AWS. A provider block for this platform needs four arguments, and none of them is optional: `platform`, `aws_region`, `aws_account_id` and `workspace_id`. The HCL below shows all four with sample values for the region, the account and the workspace.

```hcl
provider "anthropic" {
  platform       = "aws"
  aws_region     = "us-west-2"
  aws_account_id = "123456789012"
  workspace_id   = "wrkspc_01AbCdEf23GhIj"
}
```